**Q: I put `HTTPS_PROXY` in Claude Code managed settings, so sign-in, Web Fetch in the Claude tab and sandbox commands all use it now, right?**

They don't. In Claude Desktop on 3P, proxy variables in Claude Code managed settings reach only the agent process, the Claude Code engine. They don't affect the app itself, the sandboxed shell where task commands run, or other traffic that bypasses the app proxy.

One exception exists in Claude Desktop 20.24353.0 or later. While you pin a proxy (with `egressProxyUrl` or `egressProxyPacUrl` in managed configuration), these variables also apply to the Git fetches and pushes that the app itself makes for local Code sessions. If Git can't reach a host through your proxy, list that host in `NO_PROXY`.